On his first day at an agency, a front-end contractor called Dae-jung opened a client repository in his terminal and Claude Code asked him about each MCP server the project defined. He had configured nothing and assumed something was broken.

This is the default behavior. The Claude Code setting `enableAllProjectMcpServers` decides whether servers in a project's `.mcp.json` file are approved wholesale. It is unset by default, and when it is unset or `false`, interactive terminal sessions ask the user to approve each pending server. Writing it out gives the same prompts:

```json
{
  "enableAllProjectMcpServers": false
}
```

Dae-jung should not treat `false` as a block, because some other sessions connect such a server without asking. To have a session skip a specific server, he can list its name in `disabledMcpjsonServers`, which rejects it from any settings file the session loads.